Upgrading from Claude Sonnet 4.5 to Claude Sonnet 4.6 changes what happens to earlier thinking by default. Sonnet 4.5 and earlier hold on to thinking only for the turn in progress, while Sonnet 4.6 and later keep all of it. Opus made the same switch between Claude Opus 4.1 (and earlier) and Claude Opus 4.5 (and later). These defaults apply whenever a Claude API request lacks the beta context editing strategy `clear_thinking_20251015`.